Proof that Anthropic accepted a GitHub Actions job's identity token comes in two response fields from the Workload Identity Federation (WIF) exchange. One holds the Anthropic access token for the Claude API, recognizable by the leading characters `sk-ant-oat01-`; its field name is `access_token`. The other gives the token's lifetime as a number of seconds, not minutes, and is called `expires_in`.